Whether Claude wrote a brand-new file or one that was already in the container can be read from a single boolean in the Claude API's code execution response:

```json
{
  "type": "text_editor_code_execution_create_result",
  "is_file_update": false
}
```

A `false` in `is_file_update` means that nothing existed at that path beforehand. This result follows a `text_editor_code_execution` call whose input has `command` set to `"create"`, a `path` such as `"new_file.txt"`, and the text to write, such as `"Hello, World!"`, in `file_text`.